**What budget changes does Claude Managed Agents allow once a session is underway? Ours ran out halfway through a code migration.**

Claude Managed Agents (in beta) allows two, provided the session was created with a budget. You can replace the cap by sending a new `max_list_cost`, an amount in cents, so "500" means $5 and "2000" means $20. Or you can remove the budget by passing `"budget": null`. Either update automatically resumes the work that paused at the cap, so the migration continues in the same session.

Each option has a condition. A replacement cap must be strictly greater than the list cost the session has already consumed. Removal can't be undone, because the session won't accept a budget again afterward.